The phrase `retention overrides` marks the Compliance API local session 503 that has nothing to do with load:

```text
The local-sessions index cannot currently evaluate retention overrides for this page. Try again later.
```

It means a retention or data-handling setting applying to one or more of the requested sessions could not be evaluated yet. The cause lies in the data and settings of the organization that ran the session, and the condition can persist for an extended period. Do not leave a paginated walk open in the hope that it clears. Local sessions run on users' machines.